**Fable 5.2 effort curve on research tasks: flat or steep?**

**Answer:** Nearly flat from `low` to `medium`, then a clear step at `high`. Anthropic tested Claude Fable 5.2 before its release on DeepResearch Bench II, on November 3, 2026. Across the 44 tasks that all settings answered and the judge fully graded, it scored 54.5% at `low` effort ($1.50 USD per task), 55.0% at `medium` ($2.20 USD), and 57.7% at `high` ($4.86 USD). The gain of `medium` over `low` was 0.6 points, and its 95% interval (-0.6 to 1.8) includes zero. Going from `low` to `high` gained 3.3 points (1.7 to 4.9) and cost about 3.2 times as much per task. These differences were computed task by task before rounding, so they don't exactly match subtracting the scores.